The `TryPick*` methods of the Anthropic C# SDK narrow a `ContentBlock`, the union wrapper in a Claude response's `Content`, to one concrete variant. They are an alternative to combining `.Value` with `OfType<T>`. `TryPickThinking` yields a `ThinkingBlock` whose text is in `Thinking`, and `TryPickText` yields a `TextBlock` whose text is in `Text`. Thinking blocks precede the text block in the list.

```csharp
foreach (var block in response.Content)
{
    if (block.TryPickThinking(out ThinkingBlock? t))
    {
        Console.WriteLine($"[thinking] {t.Thinking}");
    }
    else if (block.TryPickText(out TextBlock? text))
    {
        Console.WriteLine(text.Text);
    }
}
```